Token Weather, a Claude Code mod in anthropics/claude-code-playground that shows a context-window forecast above the prompt, first used emoji for its weather icons. Those emoji weren't in the test terminal's font. The mod switched to single-width text symbols, which line up in any terminal font, and its forecasts now use ☀, ☁, ☂, ☇ and ↯ for Clear, Cloudy, Showers, Storm and Compact soon.